The `incident-investigate` checklists in Anthropic's claude-tag-oncall plugin open their severity questions with the breadth of user impact. They distinguish five cases: everyone, a region or cohort, one customer, internal only, and nobody yet. Claude is told to describe the impact first in terms of what people experience, with "can't check out" as the example, and only afterwards to give the share of users affected.